A configured cap on metered spend for one scope and period is represented in the Claude API by the `SpendLimit` type. A row of the per-member effective-limit report is represented by `SpendSummary`, and that report comes from this endpoint:

```
GET /spend_limits/effective
```

Both types show up in the `IncreaseRequestApproveResponse` object for spend limit increase requests, the cap under `spend_limit` and the report row under `spend_summary`, and both are nullable.